**Poor chunking and words with two senses**

Poor chunking, meaning a bad way of cutting documents into retrievable pieces, can make a RAG (Retrieval Augmented Generation) pipeline for Claude on Google Cloud's Vertex AI return the wrong section of a document. Picture a document with one section on medical research and another on software engineering. A user asks, "How many bugs did engineers fix this year?" The pipeline might supply the medical research content, simply because that section contains the word "bug" in a different context.